Approximately 89% of human agents' quality is the level that Anthropic's case study reports for automated after-call work at SK Telecom (SKT). The comparison sets responses from the Claude-powered system against those of the company's human customer service agents. It applies to SKT's post-call processing, one of two solutions the company built with Claude in Amazon Bedrock.